**Deciding which host sees Claude Code's settings hash**

The hash of a session's managed settings, which Claude Code v2.1.327 or later sends as `x-claude-code-managed-settings-checksum`, should be treated as sensitive, so its destination matters. With a custom base URL, you control that destination by defining the gateway address and the hint header switch side by side, in the same managed settings file or the same MDM profile. The two variables are `ANTHROPIC_BASE_URL` and `CLAUDE_CODE_GATEWAY_HINT_HEADERS`, shown here in `managed-settings.json`:

```json
{
  "env": {
    "ANTHROPIC_BASE_URL": "https://llm-gateway.example.com",
    "CLAUDE_CODE_GATEWAY_HINT_HEADERS": "1"
  }
}
```